**I can't find a toggle called "Human Review" anywhere in the Claude Console. How do people disable it?**

The setting is phrased as a question: **Who reviews flagged cases?** Choosing **My organization** turns Anthropic Human Review off, and choosing **Anthropic** turns it on. This applies on Claude Platform for workspaces on Anthropic-managed storage (storage that Anthropic runs), and only if the Claude Console shows that setting.

Human Review and Anthropic Human Review are the same thing. While it's on, a small, specialized team at Anthropic can review what automated safety monitoring finds. A change in either direction can take up to 2 hours to apply. If your workspace is on Enterprise Frontier Safeguards (EFS, in beta), Anthropic Human Review is always off already.